`expires_in_seconds` is the name the Claude Files API uses for file expiration. Expiration is one of several things the Files API handles. The others are uploading files, downloading files and referencing files in messages. The API works with a documented set of supported file types, so a developer should confirm that a given type is on that list at `https://platform.claude.com/docs/en/build-with-claude/files.md`.